**Get Zoom Room sensor data and Get Zoom Rooms virtual controller URL**

Get Zoom Room sensor data and Get Zoom Rooms virtual controller URL are Zoom API endpoints that the partner-built Zoom plugin's granular OAuth scopes reference lists with an `:admin` scope only. Neither has a `:master` variant in that file, `granular-scopes.md`, which sits in Anthropic's knowledge-work-plugins repository. Both scopes use the `read` action.

```text
Get Zoom Room sensor data              zoom_rooms:read:sensor_data:admin
Get Zoom Rooms virtual controller URL  zoom_rooms:read:virtual_controller:admin
```